Voice Cleaner, a Claude marketplace plugin that removes background noise from speech in files from a user's MegaScenes library, handles a video by changing its audio alone. Its listing states that the picture stays exactly the same and that only the sound track is replaced. The cleaned copy that Voice Cleaner saves to the library therefore shows the same picture as the video it started from, paired with a new sound track.